**Has the Claude Code team ever shown publicly how they use Claude Code in their own day-to-day work? I'd like to watch someone who builds it actually use it.**

Yes. The Code w/ Claude 2026 event included a session titled "Live coding session with Boris Cherny and Jarred Sumner." Boris Cherny, Head of Claude Code, and Jarred Sumner, creator of Bun, livestreamed their everyday workflows together. The session was framed around the question of how the Claude Code team uses Claude Code themselves. A recording is available from the session's page on claude.com, so you can watch it even if you missed the livestream.